A real-estate analytics vendor's scheduled job finally reports good news for a brokerage that applied to Anthropic. The developer plans to delete the job, flip the traffic over and consider the account finished.

More work remains under Enterprise Frontier Safeguards (EFS) on Claude Platform. Once the `storage`, `cmek` and `human_review_exemption` features on the brokerage's user profile are `active`, the vendor sets up the brokerage's bucket and key. After that, it sends requests with the user profile ID in the `anthropic-user-profile-id` header. A customer who holds their own bucket is served through their linked workspace.

The scheduled job stays in place. The vendor keeps checking all three features and uses EFS for the brokerage only while they remain `active`. To end EFS, the vendor moves the traffic.